A team lead plans to pass a departing analyst's saved Claude conversations to a successor. He figures that deleting the settings folder from the copy strips out all the logins.

It removes only some of them. A Claude Office add-in export, made with the `claude-for-msft-365-install` plugin's scripts, contains conversation text and the add-in's sign-in credentials, which sit in local storage. It also holds connector tokens in the `claude-mcp-gateways` database. That database is its own folder on macOS and sits inside the `.indexeddb.leveldb` folder on Windows, so deleting the local storage folder does not remove every credential.

On Windows, `Local Storage` is the whole profile's store, so it also holds whatever other add-ins and sites keep there, which can include their credentials. A rebuilt machine signs in again regardless.